**One-hour caching and the 1M context beta for Go**

Keeping cached content with a time to live of one hour became generally available to Go users on 2025-09-02, when release 1.10.0 of `anthropic-sdk-go` promoted 1 hour TTL cache control. Three weeks before that, on 2025-08-12, release 1.9.0 of the Anthropic Go SDK had listed a new beta whose exact name is `context-1m-2025-08-07`.